`budget: null` is how UpdateSession (`POST /v1/sessions/{session_id}`) drops the cost cap from a session in the Claude Managed Agents beta.

```json
{"budget": null}
```

The removal is one-way, so the cap cannot be put back on that session. A related rule covers sessions that never had one: a `budget` can never be added after creation. Any session that needs a spending cap must receive it in CreateSession (`POST /v1/sessions`), with the amount in cents ("500" is $5).